**I'm new to tool use. What do I actually have to build so Claude can edit files in my project?**

Claude's text editor tool (`str_replace_based_edit_tool`, used through the Messages API) runs in your environment, so you implement the part that touches files. There are four steps:

1. **Write file helpers.** Create functions that read, write and modify files, and consider adding backups so mistakes can be recovered.
2. **Write a handler.** It takes a tool call and acts on its command type: `view`, `str_replace`, `create` or `insert`.
3. **Add security measures.** Validate paths against directory traversal, back up before changes, check permissions and handle errors gracefully.
4. **Process responses.** Pull the `tool_use` blocks, which are Claude's tool calls, out of each response, run them through the handler, and return a `tool_result` for each.